Enrollment opens at 9 a.m. for a coding bootcamp, and the developer's scheduler submits the request for a 300,000-token curriculum handbook at 8:30. He also assumes that a response this long carries a surcharge.

Both assumptions need correcting. The handbook uses extended output, the beta feature of the Message Batches API that raises the `max_tokens` cap from 128,000 to 300,000 through the `output-300k-2026-03-24` header, on models with a batches ceiling in the output limits table, such as Claude Opus 5.5. These requests are billed at standard batch pricing.

Time is the real constraint. One 300,000-token response can take more than an hour to generate, so thirty minutes may fall short. Batches run within a 24-hour processing window, and extended output jobs should be planned around it. Submitting the day before fits that window.